# Decision guide: should a `claude -p` run use `--bare`?

Claude Code's non-interactive mode, `claude -p`, can run with or without the `--bare` flag. Bare mode starts faster because it doesn't auto-discover hooks, skills, custom commands, subagents, MCP servers, auto memory, or CLAUDE.md. A plain `-p` run loads all of those just as an interactive session does, drawing on the working directory and `~/.claude`.

**Does the run depend on hooks?** Leave `--bare` off. Bare mode has no route for bringing hooks back. Hooks passed through `--settings` don't run, nor do those in the `hooks/hooks.json` file or `hooks` manifest key of a plugin loaded by flag. Agent SDK hook callbacks are inactive too.

**Is it a scripted or SDK call with no need for hooks?** Add `--bare`. It is the recommended mode for such calls, and a future release will make it the default for `-p`.

**Is the working directory a repository you haven't trusted?** Weigh this risk before omitting the flag. Without `--bare`, `claude -p` executes the hooks in the project's `.claude/settings.json` and connects the MCP servers listed in its `.mcp.json`, even if the folder has never been trusted. No workspace trust dialog appears, and no server asks for approval.

| Situation | Choice |
| - | - |
| Script or SDK call, no hooks needed | `claude --bare -p` |
| Settings hooks, plugin hooks, or SDK hook callbacks must run | `claude -p` without `--bare` |
| Hooks needed in an untrusted folder | Omitting `--bare` also runs that project's hooks and MCP servers unprompted |